**Lifting a reached spend cap in Linked billing**

A spend cap limits what one app can bill a customer's Claude organization each month under Linked billing (Claude Platform, beta). After the cap starts refusing requests, the customer can end the block by raising or removing it, and the change takes about a minute to apply. If the customer does neither, the refusals last until 00:00 UTC on the first day of the next month.